**Q: I've just inherited a TikTok ad account I didn't set up. If I run the audit skill from PaidSync's Claude plugin, does it start with tracking?**

It does. `tiktok-account-audit`, a skill in the TikTok Ads Skills by PaidSync.ai plugin, goes through a TikTok Ads Manager account end to end, and tracking is the first thing it checks. The audit also looks at whether each ad group can leave learning on its optimisation event, meaning the event that ad group is optimised for. Attribution settings are part of it, as are the structure of campaigns and ad groups and the way budget is split.